**`read_blocked_by_sensitivity_label` and `mail_blocked_by_sensitivity_label`**

The log of Claude Desktop's local Microsoft 365 connector, `mcp-server-office365-builtin.log`, has a `read_blocked_by_sensitivity_label` line for a blocked file and a `mail_blocked_by_sensitivity_label` line for a blocked email. The `code` in either line names the cause. These are the lines to find when the connector blocks content that has no label from the `sensitivityLabels` list of Microsoft Purview labels, which means the connector couldn't read the item's label.